A birdwatching club's sighting-log tagger comes with an example settings file offering three inexpensive-looking choices from the Claude 3 era. A new maintainer tries each against the Claude API, and every request fails.

All three models are Retired on Anthropic-operated platforms, so they are no longer available and the Messages API returns a 404 `not_found_error`. `claude-3-7-sonnet-20250219` was deprecated on October 28, 2025 and `claude-3-5-haiku-20241022` on December 19, 2025; both were retired on February 19, 2026. On that same day `claude-3-haiku-20240307` was deprecated, and it was retired on April 20, 2026.

The maintainer replaces the three entries with Active models such as `claude-haiku-5-5` or `claude-sonnet-5-6` and tests the tagging on real sightings. Amazon Bedrock and Claude Models on Google Cloud (Google managed) are partner-operated, so status and dates can differ there.